Speko, the voice AI plugin in the Claude marketplace, lets Claude buy a phone number so that a voice agent takes inbound calls. One condition applies: the purchase comes after a short business declaration. With the declaration made and the number bought, the Speko agent has a line on which it can take incoming calls.